The Helix GenoSphere plugin, which brings the Helix GenoSphere™ clinico-genomic dataset into Claude, carries a privacy statement in its Claude marketplace listing: "All responses are aggregated and statistically de-identified, with small groups suppressed to protect participant privacy." As worded, the statement covers all of the plugin's responses, which include gene-level carrier counts and patient counts for medical concepts.